**Letting an AI patch my production bugs overnight makes me nervous. Do Claude's fixes go live with nobody checking them?**

You get a review step. When the automated debugging workflow (a daily GitHub Action that has Claude fix errors found in CloudWatch logs) finishes its work, it commits the fixes and automatically opens a pull request. That pull request lets a developer verify the fixes before merging them. One requirement comes with this design: the workflow must have proper repository write permissions in order to create pull requests, so check that setting when you configure the action.